A founder planning a due-diligence tool expects it to read huge volumes of web pages, and she wants to see the price gap between a planning model and a reading model.

The Claude Cookbook orchestrator-pattern notebook for Managed Agents (beta), published July 2, 2026, pairs a Fable orchestrator with Sonnet workers. It lists these dollar rates per million tokens (MTok), taken from the pricing page:

```python
PRICES = {
    "claude-fable-5-1": {"input": 10.0, "output": 50.0, "cache_read": 0.25},
    "claude-sonnet-5-5": {"input": 2.0, "output": 10.0, "cache_read": 0.20},
}
```

So `claude-fable-5-1` is listed at $10.00 input, $50.00 output and $0.25 cache read, and `claude-sonnet-5-5` at $2.00, $10.00 and $0.20. At those rates, uncached input read by a Sonnet worker costs a fifth of the Fable price. The notebook uses the table only for an all-frontier what-if, and takes real bills from `usage.list_cost`.